# Timeline: The Webhooks a Zoom Team Chat Bot Receives Over Its Life

According to the Team Chat webhook guide in the partner-built Zoom plugin for Claude, Zoom notifies a chatbot of events through webhooks, HTTP POST requests addressed to the bot's Bot Endpoint URL. The six events in the guide's table can be arranged by the stage at which they fire.

**1. Setup, done once.** The developer enters the Bot Endpoint URL in Zoom Marketplace. The guide's examples are an ngrok HTTPS URL while developing and the developer's own domain, such as `https://yourdomain.com/webhook`, in production. On saving, Zoom sends a validation request and the endpoint gets verified. The event is `endpoint.url_validation`, which belongs to setup only and fires when the URL is configured or changed.

**2. Installation.** Adding the bot to an account produces `bot_installed`.

**3. Everyday use.** From here each event follows one pattern: a user acts in Zoom, Zoom sends the webhook, the developer's server processes it, and the server sends a response. Three events cover this stage.

| User action | Event |
|---|---|
| Messages the bot or uses a slash command | `bot_notification` |
| Clicks a button | `interactive_message_actions` |
| Submits a form | `chat_message.submit` |

**4. Uninstallation.** Removing the bot from an account produces `app_deauthorized`.

Three of the six events therefore mark setup and lifecycle changes (`endpoint.url_validation`, `bot_installed`, `app_deauthorized`), and the other three report what users do.